Halfway through a Claude Academy lesson, a DevOps engineer named Kenji pastes the sample command into his terminal and it fails because one of its flags is deprecated. He is drafting a complaint for a public forum and assumes he must stop the course until someone corrects the lesson.

The direct route is the support messenger in the corner of the Claude Academy page. Kenji sends three things through it: the course, the lesson, and the code sample that doesn't run. The report goes to the content team.

He also doesn't need to wait for a fix. He can continue with the remaining lessons and quizzes and finish the course while the sample is still as he found it.